Passing context between stages as files on the local file system, and defining small, clearly scoped tasks in YAML, are the two steps that follow planning in one company's Claude Code workflow. During planning, the team explains the objective and intent to Claude and requests a proposed approach. The people doing this form a pod of five to seven, made up of a Solution Owner, Architect, Engineers and DevOps. This is how a typical project runs at the LG CNS Build Center.